# Glossary: cache breakpoints in Claude API tool requests

**Prefix.** Prompt caching in the Claude API reuses the opening portion of a request, read in the order `tools` → `system` → `messages`.

**Breakpoint.** The position where a cached prefix ends. Developers create one with `"cache_control": {"type": "ephemeral"}`.

**Tool-definitions prefix.** The run of tools from the first entry of the `tools` array through the marked one. Marking the final tool captures all of them:

```json
{
  "tools": [
    {
      "name": "find_book",
      "description": "Search the library catalog by title",
      "input_schema": {
        "type": "object",
        "properties": { "title": { "type": "string" } },
        "required": ["title"]
      },
      "cache_control": { "type": "ephemeral" }
    }
  ]
}
```

Any tools listed above `find_book` would be cached along with it.

**MCP toolset breakpoint.** An `mcp_toolset` entry expands into several tools whose order the developer can't choose. The marker is written on the entry, and the API attaches the breakpoint to whichever tool comes last after expansion.

**Computer use and browser use breakpoint.** These toolsets also take the marker on the toolset entry, and the breakpoint falls after the toolset's definition. Their members load together as one definition, which is why `cache_control` is not accepted in a member's `configs` entry.

**Automatic breakpoint.** A breakpoint that the API inserts on the result of a server tool, such as web search, web fetch or code execution, before the next iteration of the agentic loop runs. It appears only in requests that already carry at least one `cache_control` marker.

**TTL.** The lifetime of a cache entry. The default is 5 minutes, and the automatic breakpoint always uses that default, even if the developer's own markers specify 1 hour.